**Q: What did Claude Fable 5.1's higher price buy over Claude Opus 5.5 on SWE-bench Pro?**

No measurable gain in score on the subset Anthropic tested, with each model at its default effort. Claude Opus 5.5 at `medium` solved 92.8% of tasks for $0.22 USD per solved task. Claude Fable 5.1 at `high` solved 92.3% for $1.19 USD per solved task. Opus 5.5 came in at about a fifth of the cost, and the two scores matched within run-to-run noise.

Three cautions apply. The Fable 5.1 result is a single run. Both models largely saturate this subset. And scores on the subset are not comparable to the public SWE-bench Pro leaderboard.